`is_error: true` on an `agent.tool_result` event, with content that names `url_not_allowed`, is what a `web_fetch` call produces in Claude Managed Agents when its URL falls outside the tool's own domain list. That list is the `allowed_domains` or `blocked_domains` on the tool's `configs` entry. With `"blocked_domains": ["ads.example.com"]`, for instance, a fetch of a page on `ads.example.com` gives the agent this error result in place of the page.